Savings-ceiling order is how a shortlist of Claude API cost levers is presented: largest possible saving first, with the profile evidence shown behind each number. The list should be labeled as such, because it does not say what to implement first. Application follows a fixed sequence in which free wins, which lower cost without lowering quality, come first, starting with prompt caching. Tradeoffs such as effort and model choice come last.